Verification of the Access Transparency transparency log (beta) is done per organization. A parent-organization Compliance API key can read the log of any enrolled child, but each child still needs a separate verification with its own state. With `axt-verify`, Anthropic's open-source verifier, the state is the file given to `--state`, where a run saves what it has verified. A parent with several children therefore runs the verifier once per child and gives each child a different state file instead of reusing one across all of them.